**Moving Claude Desktop from the Salesforce beta**

The move from the Salesforce beta (a managed MCP server URL ending in `headless-360`) to the current Salesforce setup in Claude Desktop has three steps:

1. A Salesforce admin completes the full org preparation, which yields a new Consumer Key.
2. The Claude admin changes the plugin marketplace entry and the MCP server entry, along with any copies in a group's permission policy, to the current values.
3. Every user installs and connects the new Salesforce plugin, because the beta's plugin stops working once the entries change.

The beta server is retired on March 8, 2027.